After a gym chain moved its class booking helper into the main agent, one repeat of a question about locker rentals failed. Lockers have nothing to do with bookings, and the operations analyst finds no explanation in the log. Anthropic's single-agent-loop-kit has a name for this outcome of a fold, the change that turns a subagent into a skill and tools in the main agent. The result is unclear when it is worse by a single rep, meaning one repeated run, on a task the fold should not touch, with no cause in the trace. The recommendation is more reps, as "When a result is unclear" in the kit's `SKILL.md` describes. All of those conditions apply; a result that is close, or worse on a few tasks, is a different case that calls for reading those traces. The person makes the final call at the check-in.